A founder doubts that code started from chat conversations ever ships in volume. He asks for a company that has run an AI across much of its Slack and counted what came of it.

NavigateAI, which builds AI copilots for construction field teams, runs Claude Tag in about 90 channels. Claude Tag is used by adding @Claude to a Slack channel, and NavigateAI applies it to alert triage, bug bashes, quick feature building and support escalations.

Anthropic's "The Claude Tag guide for startups" gives the counts as of its publication on November 13, 2026. Since June, Claude had opened about 223 PRs (pull requests) straight from NavigateAI's Slack threads. Of those, 134 had merged, with a median of two hours from open to merge. The figures belong to this one company over that period.